Position zero in a message's `content` is no guarantee of safety for a late result, the `tool_result` that an async tool call receives after its running result. Imagine a validator in application code that checks each `user` message alone and confirms that the late result is its first block. It would miss a neighboring `user` message just above that carries text or an image. The Claude Messages API merges those two messages, finds the content ahead of the result, and rejects the request with `` `tool_result` blocks must come before other content ``.